Alert text goes stale, and an incident investigation does better with the monitor's live state and thresholds. Breaking a signal down by service, region or version, getting the data series behind every chart, and overlaying deploys and events are further things an investigation in Slack can draw on. The claude-tag-oncall plugin for @Claude gets all of them from a metrics/monitoring connection; its README names Datadog, Grafana, CloudWatch and New Relic in that category.